Aisha, a freelance developer, finished a live-stream integration for one client's Zoom meetings. A second client runs its own product on Zoom Video SDK, and she is hunting for the same permission list in its settings without success.

The two setups authenticate differently. As the RTMS webhooks reference in the partner-built Zoom plugin (anthropics/knowledge-work-plugins) explains, Zoom RTMS for meetings and webinars uses a General App with OAuth credentials, and access is granted through scopes such as `meeting:read:meeting_audio`. Zoom RTMS for Video SDK uses a Video SDK App with SDK Key/Secret credentials instead of OAuth scopes.

For the second client, Aisha therefore needs a Video SDK App in Zoom Marketplace rather than a General App, and she authenticates with its SDK Key and Secret, not an OAuth Client ID and Secret.